**Gap filling in the Zoom plugin's RTMS audio recording example**

The audio recording example in the Zoom plugin's RTMS skill inserts silence into gaps so that the saved recording plays back continuously. Inside `client.onAudioData`, on an `@zoom/rtms` client, it subtracts the previous chunk's timestamp from the current one. If the gap is 500 ms or more, it writes `Math.floor(gap / MS_PER_FRAME)` silent frames of 20 ms each (`MS_PER_FRAME` is 20) to the output stream, then writes the new buffer. Gaps under 500 ms are left unfilled.

```javascript
client.onAudioData((buffer, timestamp, metadata) => {
  if (lastTimestamp !== null) {
    const gap = timestamp - lastTimestamp;

    // Fill gaps >= 500ms with silence
    if (gap >= 500) {
      const silentFrames = Math.floor(gap / MS_PER_FRAME);
      for (let i = 0; i < silentFrames; i++) {
        audioStream.write(generateSilentFrame(MS_PER_FRAME));
      }
    }
  }

  lastTimestamp = timestamp;
  audioStream.write(buffer);
});
```